A developer at a small budgeting startup wants a working example of a money-advice chat to show her team, and she doesn't want to run the agent loop on her own servers. The finance assistant quickstart fits that goal. It lives in `managed-agents/copilot-kit-ag-ui` in the anthropics/claude-quickstarts repository on GitHub, and it is a chat app in which a Claude Managed Agent acts as a personal finance assistant.

Claude Managed Agents are agents that Anthropic runs for you, with server-side sessions, sandboxed tools, and an event stream that your app consumes. The work in this app is divided accordingly. Anthropic hosts the agent loop and its container, CopilotKit renders the chat, and replies stream token by token. To see it working, she starts the development servers, opens http://localhost:5173, and asks a money question.